Claude Models on Google Cloud (Anthropic managed) is the Claude API, operated by Anthropic and billed through Google Cloud. Saved as the inference provider in the Enterprise Admin Console, it connects Claude Desktop on 3P, but two other products that the console may manage don't benefit. Claude Code outside Claude Desktop doesn't use the connection: it takes the provider and credentials set on the computer, and it doesn't start when the computer sets no provider. The Claude for Microsoft 365 add-in can't connect through it.